An app's spend cap in Linked billing (Claude API, beta) limits what the app can bill a customer each month. During approval it's typed in whole US dollars into a field that starts empty. The other choice, **Continue without a limit**, needs a confirmation and doesn't make spending unlimited. It saves no new cap, so a cap that the customer saved earlier for the app stays in force. If there is none, the customer's default cap applies. Other rules apply until the app is live.